Code that controls a Haiku model's thinking through `budget_tokens` and never sets `effort` was written for the older of two Haiku generations. That model offers manual extended thinking, lacks an `effort` parameter, caps output at 64K and has a 200K context window. It is Claude Haiku 4.5, which remains available even though Claude Haiku 5.5 has succeeded it.